**Setting max retries to 1 still sends two requests**

*I wanted exactly one attempt per call from the Anthropic Go SDK, so I passed `option.WithMaxRetries(1)`. When a rate limit hits, the server still sees the request twice. Is this a bug?*

No. The number counts retries, which are the attempts made after the first one. A value of 1 means one original request plus one retry. The default value is 2, so with no configuration a request that keeps failing with a retryable error goes out three times before the SDK returns the error. For a single attempt, pass 0, which disables retries:

```go
client := anthropic.NewClient(
	option.WithMaxRetries(0), // default is 2
)
```

Any other `n` in `option.WithMaxRetries(n)` replaces the default of 2 in the same way.